`managed-agents-2026-04-01` is the beta header for scheduled deployments, the Claude Managed Agents feature that runs an agent on a recurring cron schedule. The feature has beta status on each of the three platforms that support it: the Claude API, Claude Platform on AWS, and Claude Models on Google Cloud (Anthropic managed).